**Naming rules for Inference hooks custom request headers**

**Custom request headers** in Claude Enterprise Inference hooks, the static headers sent to the AI security server with each verdict request, follow format rules. Names use standard HTTP token characters, with `-` rather than `_`. Values must be printable ASCII. A name also must not collide with a reserved one:

* request-framing headers such as `Content-*` and `Host`
* proxy and cookie headers
* client-address headers such as `X-Forwarded-*`
* the `webhook-*` signature headers
* the `X-Anthropic-*` prefix